kb-python (kallisto|bustools) appears in the scvi-tools skill's veloVI reference, part of Anthropic's bio-research plugin, as a faster alternative to velocyto for producing the spliced and unspliced counts that RNA velocity requires. The reference runs `kb count` with the `lamanno` workflow on two FASTQ files and writes to `output`:

```bash
kb count \
    --workflow lamanno \
    -i index.idx \
    -g t2g.txt \
    -c1 spliced_t2c.txt \
    -c2 unspliced_t2c.txt \
    -x 10xv3 \
    -o output \
    R1.fastq.gz R2.fastq.gz
```